**knowledge-synthesis skill: the synthesis workflow**

The knowledge-synthesis skill of Anthropic's enterprise-search plugin (knowledge-work-plugins GitHub repository) defines a synthesis workflow for Claude. Its input is the raw results from all sources, meaning the connected company tools that were searched, and its output is a coherent answer with sources. Six steps run in order between the two: 1. Deduplicate, 2. Cluster, 3. Rank, 4. Assess confidence, 5. Synthesize, 6. Format.